# From a client ID and secret to a working token request

The IT desk of a ferry operator handed a developer three things for her Rust timetable assistant: a client ID, a client secret and a token address. The gateway in front of Claude expects an access token, and she was about to write the HTTP exchange herself.

The Anthropic Rust SDK (beta) accepts tokens from an async function passed to `credentials()`, and the `oauth2` crate can do the fetching. Run `cargo add anyhow oauth2`, then prepare two clients:

```rust
let token_url = TokenUrl::new("https://auth.example.com/oauth/token".into())?;
let oauth = BasicClient::new(ClientId::new("my-client-id".into()))
    .set_client_secret(ClientSecret::new("my-client-secret".into()))
    .set_token_uri(token_url);
let http = reqwest::Client::builder()
    .redirect(redirect::Policy::none())
    .build()?;
```

The credentials function then requests the token:

```rust
let request = oauth.exchange_client_credentials();
let token = request.request_async(&http).await?;
```

`redirect::Policy::none()` turns redirects off, so the client secret isn't sent on to another address.